A successful request for a Plugin version in a Claude Enterprise organization comes back as JSON. In an example response, `type` is "plugin_version", `id` and `plugin_id` hold identifiers, and `display_name`, `description`, `manifest_version` and `release_notes` hold descriptive text. The remaining fields are `reach` (such as "contained"), `components`, `content_scan`, `created_at` and `created_by`. The Plugins API's Get Plugin Version endpoint calls this return type `BetaPluginVersion`.

```json
{
  "created_at": "2026-03-14T09:26:53.589793Z",
  "description": "Reviews pull requests against your team's conventions.",
  "release_notes": "Adds a review checklist for database migrations.",
  "type": "plugin_version"
}
```